**Choosing a rotation method when availability matters**

A team that cannot accept tunnel pods failing to reconnect during a credential change has a choice to make about how its Claude Platform MCP tunnel (research preview) is provisioned. Rotating by hand in the Console leaves the cluster holding an invalid token until someone refreshes the `mcp-tunnel-token` Secret and the rollout completes, which is why that refresh should follow quickly. For tighter availability needs, let the Anthropic Helm chart perform the rotation atomically. It does so under programmatic access, meaning Workload Identity Federation.